**Before a paid eval run on the Claude API, how do I check that my token settings are big enough? I figured I'd notice if answers got cut.**

You may not notice, since truncation is easy to misread as the model choosing to stop. Check ahead of time instead. Find the longest prompt in the case set and the longest plausible correct answer, then compare them against the configured context window and `max_tokens`. The goal is that no case gets clipped by either limit.

The runner also needs to make truncation visible when it happens. A response cut off at `max_tokens` must surface in the results as `status: truncated`, and it must not be recorded as a wrong answer. Otherwise a tight limit appears in the score as a model error.